**Questions and answers: finding names in the Anthropic C# SDK for the Claude API**

*I know a feature's main type but not its properties. Where do I look?*

Search the installed assembly. Suppose you are adding a task budget, a beta feature that the C# SDK expresses as a `BetaOutputConfig` holding `TaskBudget = new BetaTokenTaskBudget { ... }` and sends through `client.Beta.Messages.*`. To see which related class and property names exist, run:

```bash
strings ~/.nuget/packages/anthropic/*/lib/*/Anthropic.dll | grep -i taskbudget
```

Any search term can replace `taskbudget`. The command is fast and is enough for locating class and property names.

*Wouldn't a small reflection program give me an exact member list?*

It would cost more time than it saves. A reflection probe launched with `dotnet run` has a slow first compile, slow enough that many environments push it to the background and leave you polling for it. Put the names that `grep` returned into `Program.cs` and compile. If one is wrong, the compiler identifies it within a few seconds:

```text
error CS1061: 'X' does not contain a definition for 'Y'
```

*I searched for `output_tokens` and got nothing. Is the field missing from the SDK?*

No. `output_tokens` is a wire-format name, the snake_case spelling used by the API itself. `Anthropic.dll` stores those names differently, so `strings` does not show them. The same happens with `stop_reason`.

*How do I read such a field, then?*

Convert the wire name to PascalCase, because that is how the C# SDK names its properties:

```csharp
Console.WriteLine(response.Usage.OutputTokens);  // output_tokens
Console.WriteLine(response.StopReason);          // stop_reason
```

When the wire name is already known, there is nothing to probe for: write the PascalCase property and let the build confirm it.